`bun add @modelcontextprotocol/sdk zod` installs the dependencies of the example webhook channel for Claude Code, an MCP server that forwards HTTP POSTs into a session. `zod` goes in alongside the MCP SDK because the permission relay examples, which forward tool approval prompts, import it directly. Channels are in research preview, and Team and Enterprise organizations must explicitly enable them.

```bash
mkdir webhook-channel && cd webhook-channel
bun add @modelcontextprotocol/sdk zod
```